**Questions and answers on the origins of MCP's SEP-985**

**What problem did SEP-985 address?**
When this Model Context Protocol (MCP) proposal was created on 2025-07-16, an MCP server returning 401 Unauthorized was required to include the HTTP WWW-Authenticate header to show where its OAuth 2.0 protected resource metadata could be found. That metadata is what gives a client the authorization server URL. The proposal sought to loosen the requirement.

**Who found the requirement difficult?**
The difficulty fell on large-scale, dynamic, multi-tenant deployments. These often place authentication in a centralized service apart from the backend resource servers, and separation of concerns and infrastructure complexity make it hard for the backends to inject the header. With hundreds or thousands of MCP instances being created and destroyed dynamically, a header-only rule would mean significant communication overhead between components.

**Did loosening the rule break with the RFC?**
It did not. SEP-985 quoted RFC 9728, Section 5: "A protected resource MAY use the WWW-Authenticate HTTP response header field, as discussed in RFC 9110, to return a URL to its protected resource metadata to the client." Because the RFC makes the header optional, MCP could allow more flexibility and remain compliant.

**Where is the proposal recorded?**
It is PR #985, authored by sunishsheth2009, on the Standards Track, under the title "Align OAuth 2.0 Protected Resource Metadata with RFC 9728."

**Can an implementer treat SEP-985 as the rulebook?**
No. Having reached Final status, it is preserved as a record of the accepted design and omits protocol changes made afterward. The current MCP specification and its changelog hold the authoritative requirements.